**Getting more than 20 tunnels per page**

Without any page-size setting, a List Tunnels request to the Claude API returns at most 20 tunnels per page. A single page can hold up to 1000, and the optional query parameter that raises or lowers the cap is `limit`. The request below asks for the maximum. It includes the beta header that the research-preview Tunnels API needs; that API can change with no deprecation period.

```bash
curl "https://api.anthropic.com/v1/tunnels?limit=1000" \
    -H 'anthropic-version: 2026-10-21' \
    -H 'anthropic-beta: mcp-tunnels-2026-06-22' \
    -H "Authorization: Bearer $ANTHROPIC_API_KEY"
```